Before rolling out Claude Code to its programmers, a point-of-sale vendor for food trucks drafts a plan: build a separate area for coding traffic, hand out keys, and revoke each key when someone leaves. Claude Platform already does most of this.

The first time a member of the organization signs in to Claude Code with a Claude Console account, Anthropic automatically creates the Claude Code workspace and adds that member. Later members are added the same way. This workspace isolates Claude Code's API keys, usage and rate limits from other workloads, such as the vendor's live menu assistant.

Keys are not handed out. Claude Code mints a per-user API key in the workspace at sign-in, and keys can't be created there manually from the Console. Each key is bound to the member who created it and stops working when that member is removed from the workspace or organization.